Judging whether a new request changes an old conclusion means seeing the earlier decision, the present differences, and the places where they conflict. Claude Cowork can lay those out in a short document that also names the affected parts of the prior review and links every point to its exact origin for checking. That document is the topic brief, produced by the `/brief` skill in the Legal plugin.